Getting nothing but records of Anthropic personnel viewing your data takes one optional addition to an Activity Feed request on Claude Platform on AWS. The addition contains square brackets, and they have to stay URL-encoded: literal brackets cause a mismatch with the signature made from your AWS credentials. Append the following to the query string of `/v1/compliance/activities` to limit the Compliance API response to Access Transparency events:

```
activity_types%5B%5D=anthropic_access
```